"Login first, but don't close off any billing options for later," says the founder of a desktop comic-lettering program. The developer is about to register it so artists can log in with their Claude accounts, and the program has no server behind it today.

The client type chosen for the OAuth app matters here. For signing in with Claude (a Beta Service), a desktop app without a back end is a public client, which sends no credential. A public client can't add Linked billing. Only a confidential client can, which is the type whose back end authenticates the app with a client secret or a signed JWT called a client assertion (`private_key_jwt`).

If Linked billing is in the plans, the team needs a server that it runs and an app whose **Authentication mode** is the confidential client type.